Four chores come with a live Claude Managed Agents event stream in Go: arrange for it to be closed, step forward, fetch the event you stepped to, and look for an error after the loop. The SSE (server-sent events) stream from `client.Beta.Sessions.Events.StreamEvents`, part of the Anthropic Go SDK's beta namespace, has a method for each. Closing is `Close()`, deferred immediately. Stepping is `Next()`, fetching is `Current()`, and the final check is `Err()`.

```go
s := client.Beta.Sessions.Events.StreamEvents(ctx, session.ID, anthropic.BetaSessionEventStreamParams{})
defer s.Close()
for s.Next() {
    handle(s.Current()) // your own handler
}
err := s.Err()
```